**Design Note: A Shell Summary of an Environment's Configuration**

**Goal.** Print the network settings and package lists of one environment, using the Claude API's beta Get Environment endpoint (`GET /v1/environments/{environment_id}`). The response is saved as `env.json` and read with `jq`.

**Branch on the config type.** The endpoint returns a `BetaEnvironment` object, one unified resource for cloud and self-hosted environments. Anthropic's example response shows the cloud case, where `config` contains `"type": "cloud"`, a `networking` object and a `packages` object. The tool relies on that layout only when `config.type` equals `"cloud"`, and otherwise prints `config` unchanged.

```bash
jq 'if .config.type == "cloud"
    then {networking: .config.networking, packages: .config.packages}
    else .config end' env.json
```

**Network fields.** For the example environment, the summary shows `"type": "limited"`, `allow_mcp_servers` set to false, `allow_package_managers` set to true, and `allowed_hosts` as an array containing `"api.example.com"`.

**Package fields.** The `packages` object carries `"type": "packages"` beside six arrays, one for each of `apt`, `cargo`, `gem`, `go`, `npm` and `pip`. Since `type` is a string among arrays, a loop over package managers must skip it:

```bash
jq '.config.packages | del(.type)' env.json
```

On the example, this prints `"pip": ["pandas", "numpy"]` and five empty arrays.

**Failure handling.** When the status is not 200, the tool logs the status and `error.details.error_code`. That field holds the endpoint's two specific codes, `organization_on_hold` and `claude_code_key_creator_not_member`, each returned with HTTP 400. A fallback branch prints the raw body, because the general HTTP errors that any method can return are also possible.